A lab automation team notices a pattern in its logs. Whenever the server that catalogs their samples freezes, their agent gets an error a little over five minutes later, never sooner. Nobody on the team remembers configuring such a delay.

Their agent runs on Claude Managed Agents (beta) with a self-hosted worker built on the Python SDK. The worker is the process that runs sessions on their own machine, and it reaches the catalog as a wrapped MCP server. Because their MCP client has no timeout, the hung call lasts until the backstop fires. In Python, that backstop is the worker's tool call limit, which fires after 325 seconds, and only then does the call become an error tool result. The delay in the logs is this limit at work. To stop depending on it, the team can put a timeout on the MCP client.